**EKS pod can't federate to the Claude API. What's the usual culprit?**

Look at the audience first. On the EKS side, Workload Identity Federation exchanges most often fail because the projected token's `aud` claim doesn't match the federation rule. The default token from IAM roles for service accounts (IRSA) carries `aud: sts.amazonaws.com` and is for AWS API calls, not this exchange.

Fix it by projecting a second token with Anthropic's audience in the Pod spec:

```yaml
volumes:
  - name: anthropic-token
    projected:
      sources:
        - serviceAccountToken:
            audience: https://api.anthropic.com
            expirationSeconds: 600
            path: token
```

Mount that volume at `/var/run/secrets/anthropic.com` and point `ANTHROPIC_IDENTITY_TOKEN_FILE` at `/var/run/secrets/anthropic.com/token`. The authentication history page in the Claude Console shows the actual deny reason.